**Agent toolset entries for the web tools**

`agent_toolset_20260401` is the toolset type that supplies an agent's built-in tools in Claude Managed Agents, which uses the beta header `managed-agents-2026-04-01`. Its `configs` array can hold an entry named `web_search` and another named `web_fetch`. A domain list on such an entry decides which sites that tool can reach. The same entries accept two further settings: `max_content_tokens` caps fetched content for `web_fetch`, and `user_location` localizes results for `web_search`.

```python
{
    "type": "agent_toolset_20260401",
    "configs": [
        {"name": "web_search", "allowed_domains": ["arxiv.org"]},
        {"name": "web_fetch", "max_content_tokens": 50_000},
    ],
}
```